The fakechat quickstart is a hands-on demo for Claude Code channels. Channels, now in research preview, are MCP servers that you install as plugins and that push events into a running Claude Code session. The quickstart demonstrates that plugin flow, and it is meant to be tried before you connect a real platform such as Telegram, Discord or iMessage.